**Project plan: sequencing a Claude Enterprise MCP tunnel rollout**

Goal: members use our private Model Context Protocol (MCP) documentation server in claude.ai. Each milestone depends on the one before it.

**Milestone 1: access.** Anthropic switches MCP tunnels on one organization at a time, and we can't do it ourselves. The Claude Enterprise plan is required, and some compliance configurations exclude the feature. Send the Anthropic account team a request with the organization ID from **Organization settings > Organization and access** (`https://claude.ai/admin-settings/organization`).

**Milestone 2: tunnel and tokens.** This belongs to an Owner, meaning a member who holds the Owner or Primary Owner role. The Owner creates both in claude.ai under **Organization settings > Tunnels** (`https://claude.ai/admin-settings/tunnels`) and passes the tokens on.

**Milestone 3: the install.** The infrastructure team uses the tokens to run the tunnel stack in our network. The stack is a few containers from Anthropic's published images, and a single deployment of it, in a cluster or on a host, is an install. The team chooses between Helm on Kubernetes and Docker Compose on a Linux host.

**Milestone 4: the connector URL.** The team reports the name of the route, which is the stack's pointer to the server, and the server's path. The name goes in front of the tunnel domain as a subdomain, and the path goes at the end. For domain `abc123.tunnel.anthropic.com`, route `docs` and path `/mcp`, the result is `https://docs.abc123.tunnel.anthropic.com/mcp`.

**Milestone 5: the connector.** Work returns to the Owner, who adds the connector under **Organization settings > Connectors**. We test it from Claude, since only Claude can send requests to the tunnel domain.